**`sched runs` on Kubernetes**

On Kubernetes, `cma-server sched` with `runs` shows the open workflow runs of a self-hosted Claude Managed Agents server, which gives you their session IDs and run IDs. Workflow runs are background executions of agent-written scripts under dynamic workflows (beta). Call it through `kubectl`:

```bash
kubectl -n cma-server exec deployment/cma-server -- /usr/local/bin/cma-server sched -config /etc/cma-server/config.yaml runs
```

When the server values file sets `earlierNames: true`, use the earlier object names in this command.